A travel-itinerary app is hosted on Google Cloud and calls Claude with an API key. Its developer is asked which Google Cloud Claude offering the app is on, and finds that every request goes to `api.anthropic.com`.

The app is on neither. Calling `api.anthropic.com` with an API key means using neither Claude Models on Google Cloud (Anthropic managed) nor Claude Models on Google Cloud (Google managed). Those two offerings use Google Cloud credentials, and their requests go to `claude.googleapis.com` and to Agent Platform hosts, respectively.

If the team wants the calls to go through its Google Cloud project, they can be moved from the existing Anthropic organization to Claude Models on Google Cloud (Anthropic managed), following that offering's steps for moving from an existing Anthropic organization. The request format there matches the Claude API, billing goes through Google Cloud Marketplace, and the project gets a new Anthropic organization.